**I pictured the Claude bash tool as one-and-done: Claude names a command, I run it, finished. Is there more to it?**

Running the command is only the second of four steps. Each call to the bash tool on the Claude API is a round trip:

1. Claude returns a `tool_use` block holding the `command`.
2. Your application executes it in the bash session that it maintains.
3. Your application sends the output to Claude in a `tool_result` block.
4. Claude either requests a further command in that same session or replies with text.

Stopping after step 2 leaves Claude without the output. Step 4 can also lead back to step 1, so write the handler as a loop that continues for as long as Claude asks for commands.